`allowAppleEvents`, the Anthropic Sandbox Runtime (srt) option that lets a macOS-sandboxed command send Apple Events and Launch Services open requests, comes with a rule for embedders, the programs that build srt in. The README says they should source the option only from trusted user-level configuration and never from project-local files in a checked-out repository. Reading it from such files would let an attacker-authored project elevate its own sandbox permissions.